**I planned to set the workspace header once on a shared client and use it for everything, Admin API calls included. Any catch?**

One catch: the Admin API refuses the `anthropic-workspace-id` header, so a client that sends it by default isn't suitable for those calls.

Naming a workspace matters when your API key isn't scoped to a single one. The Anthropic Rust SDK (beta) offers two ways. You can set the header for the whole client:

```rust
let client = anthropic::ClientBuilder::from_env()
    .default_header("anthropic-workspace-id", id)
    .build()?;
```

Or you can name the workspace per request by calling `.workspace_id("wrkspc_...")` on each request's params. If you choose the default header, keep it off the client you use for the Admin API.